Dispatchers at a bicycle courier firm rely on an assistant that assigns deliveries using a low-cost Claude model. Routine assignments go fine. When a road closure and two late riders collide, though, the developer's workaround is to dump the case into a queue and rerun it by hand on a stronger model.

That workaround resembles a common multimodel pattern on Claude Platform: executor and advisor. The executor carries out the task, and when it meets a hard decision it escalates that decision to the advisor.

Here the lower-cost model stays on as executor for the steady stream of assignments, and a frontier model advises on the tangled cases. Because most of the work is routine, most tokens are billed at the lower rate. "Optimizing for cost and intelligence" describes the strategy with measured examples and implementation options.